**The Node.js example in `setup-zoom-websockets`**

The Node.js example in the Zoom plugin's `setup-zoom-websockets` skill relies on `ws` for the socket and `axios` for the token request. It registers handlers for `open`, `message`, `close` and `error`. Each message is parsed with `JSON.parse` and dispatched by a `switch` on `event.event`, and a comment marks `close` as the place for reconnection logic.

```javascript
const WebSocket = require('ws');
const axios = require('axios');

ws.on('message', (data) => {
  const event = JSON.parse(data);
  switch (event.event) {
    case 'meeting.started':
      console.log(`Meeting started: ${event.payload.object.topic}`);
      break;
  }
});

ws.on('close', (code, reason) => {
  console.log(`Connection closed: ${code} - ${reason}`);
  // Implement reconnection logic
});
```